**Checking my design for a C++/CLI wrapper: the events are public for C#, but the methods that raise them aren't. Is that how Zoom's Windows Video SDK guide does it?**

That matches. In the callback pattern of the UI Integration Guide for Zoom Video SDK Windows, part of the Zoom plugin in anthropics/knowledge-work-plugins, the managed wrapper declares ordinary .NET events under `public:` for C# consumers. The methods that the native callback handler calls to raise those events go under `internal:`. In the sample they are `FireManagedEvent`, which takes a code and a message, and `FireDataEvent`, which takes a managed byte array.

```cpp
public ref class ManagedWrapper {
public:
    event EventHandler<EventArgs^>^ SomethingHappened;
    event EventHandler<DataEventArgs^>^ DataReceived;

internal:
    void FireManagedEvent(int code, String^ message);
    void FireDataEvent(array<Byte>^ data);
};
```